An agent that is asked to turn failing tests green needs broken code to work on and tests that expose the breakage. For Claude Managed Agents, which is Anthropic's hosted runtime for agents that keep state and use tools, the claude-cookbooks repository supplies such a pair. Three bugs were deliberately planted in `calc.py`, and `test_calc.py` holds three assertions that detect them. Together the two files form the "iterate" fixture, found under `managed_agents/example_data/iterate` and consumed by `CMA_iterate_fix_failing_tests.py`.